Whether to think, and for how much, is left to Claude on nearly every model that Claude Managed Agents runs. Take a team that moves an agent from a Claude 4.5 model to a model outside that group. Before the move, the agent used extended thinking, with a fixed token budget that the team couldn't alter. Afterward, Claude determines the amount of thinking itself. The name of this mode is adaptive thinking, and Managed Agents selects it for all models except the Claude 4.5 models.